**Which part of a skill to fix when it misbehaves**

When a Claude skill's outputs vary in unexpected ways, the part of SKILL.md to clarify is the instructions, which say how to execute the task. When the skill activates inconsistently, the part to refine is the description, which says when to activate it. Spotting either problem depends on watching the skill in real-world use. Anthropic's guide "How to create Skills" sets out this advice under the heading "Iterate based on usage."